Old theatre playbills, scanned at 1075x1520, are being indexed for a local history website. A standard-tier Claude model (any model other than Claude 4.7 and later) returns boxes around the cast lists. Since both sides are below 1568 px, the developer draws the boxes without conversion, and they come out small and shifted up and left.

The scans pass the edge limit but fail the Claude API's second limit. An image costs `ceil(width / 28) * ceil(height / 28)` visual tokens, and the standard tier allows 1568. A 1075x1520 scan costs 39 * 55 = 2145, so Claude resizes it to 924x1307 and reports positions on that smaller image.

The most reliable fix is to send the scans at 924x1307 and use the boxes on that version. To mark the original scan, multiply x by 1075/924 and y by 1520/1307.